**Setting on-call severity: if an EFS bucket goes unreachable overnight, can it wait until Monday?**

Probably not, because the window is 24 hours. With Enterprise Frontier Safeguards (EFS) on Amazon Bedrock, retained prompts and responses go to an S3 bucket protected by a KMS key. If either the key or the bucket becomes unavailable, restore access within 24 hours.

Past that point, end customers can lose access to the models that EFS covers. The risk extends to every end customer who uses that bucket and key, so an outage on storage that several projects share puts all of those customers at risk together. A Friday-night failure left until Monday is well beyond the limit.